**If I pause a scheduled deployment, does that kill the session that's in progress?**

No. In Claude Managed Agents (beta, header `managed-agents-2026-04-01`), a scheduled deployment creates a session each time its cron schedule fires. Pausing suppresses those scheduled triggers from that point on, and any session already running carries on. The deployment then shows `paused_reason: {"type": "manual"}`.

In the Python SDK, with `deployment` as your deployment object:

```python
client.beta.deployments.pause(deployment.id)
```

The raw HTTP equivalent is `POST /v1/deployments/{deployment_id}/pause`.

A pause also doesn't block manual runs. You can still trigger the deployment on demand while it is paused, so a pause is no guarantee that zero new sessions get created. It only silences the schedule.